**Exercise: four refused requests, four retries**

Each request below went to claude-fable-5-1 on the Claude API with the fallback credit beta (`fallback-credit-2026-07-01`) and was refused with a fallback credit token. A retry on a permitted fallback model redeems the token either by resending the original body or by appending the refusal's partial response as an assistant message. Decide what to do next.

1. Server tools ran before the refusal, with no output format or forced tool. The developer resent the original body.
2. No server tools ran, `tool_choice` was `any`, and the developer appended the partial response.
3. The developer appended the partial response and got `fallback_credit_token: request body (including render-shaping fields such as tool_choice/thinking) does not match the original refused request`.
4. Server tools ran, and the request set `output_config.format`.

**Answers**

1. The API returns `fallback_credit_token: this token must be redeemed by continuing the partial response (append the assistant content from the refusal)`. Append that content.
2. A forced `tool_choice`, meaning `any` or `tool`, rules out the appended form, and so does `output_config.format`. The error starts `fallback_credit_token: the appended-assistant retry form is not available`. Resend the original body without the assistant message.
3. The appended response may not match or may not be accepted, so resend without it and keep the token. The same message has a second cause: a field, message or beta that differs from the refused request. In that case, restore the difference or retry without the token.
4. Neither form can redeem this token, and a forced tool in place of the output format would end the same way. Discard the token. A tokenless retry runs and bills the server tools a second time, so show the caller that cost or the error.